**Q: I review other people's spreadsheets for a living and I'm picky about how models are built. What construction standards does the `creating-financial-models` skill commit to?**

Five modeling standards appear among the best practices in `creating-financial-models`, the "Financial Modeling Suite" custom skill in Anthropic's claude-cookbooks repository. Formatting and structure are to be consistent. Assumptions are to be documented clearly. Inputs, calculations and outputs are kept separate from one another. The model includes error checking and validation. The fifth standard is version control with change tracking. These sit alongside two other groups of best practices in the skill, its valuation principles and its risk management practices.